# Redlining a draft wiki entry for Claude Models on Google Cloud (Anthropic managed)

A colleague drafted five lines on account setup for Claude Models on Google Cloud (Anthropic managed). Each draft line appears below with the editor's correction.

**Draft: "Activate the organization, then buy the listing."**
The sequence is reversed and incomplete. Setup runs in four steps: subscribe in Google Cloud Marketplace, enable two services on the project, set up the Anthropic organization, then open the Claude Console. A further project repeats steps 2 through 4 in that project.

**Draft: "Sort out our discount once usage starts."**
Move this line above step 1. Discounts can't be applied to past usage, so a customer with an existing discount contacts the Anthropic or Google Cloud account representative before any setup step.

**Draft: "Services can only be enabled with gcloud."**
The Claude page in the Google Cloud console and **APIs & Services** work too. For the command line, give the full command and tell readers to substitute their project ID for `my-project-id`:

```bash
gcloud services enable claude.googleapis.com \
  anthropic-managed-claude.cloudpartnerservices.goog \
  --project=my-project-id
```

Add a note: when gcloud can't find `anthropic-managed-claude.cloudpartnerservices.goog`, rerun the command as the account that completed the Marketplace purchase, or contact the Anthropic account representative.

**Draft: "Assume it worked."**
Replace the assumption with a check, and say that both service names have to be in the output:

```bash
gcloud services list --enabled --project=my-project-id
```

**Draft: "Open the Claude Console. Done."**
One task remains inside the Claude Console. Find the workspace ID, copy it and send it to the developers, because everyone who calls Claude Models on Google Cloud (Anthropic managed) needs it.